Tokenizer generation determines how much text 1M tokens represents on Claude models:

| Tokens | Tokenizer | Approximate size |
| :---- | :---- | :---- |
| 1M | Current, introduced with Claude Opus 4.7 | 555k words, or 2.5M Unicode characters |
| 1M | Models before Claude Opus 4.7 | 750k words |

As a further reference point, 200k tokens is roughly 150k words. All of these figures are approximations.